Five join retry attempts, a 60000 ms interval between them and the name "Transcription Bot" are the defaults that the example bot in the Zoom plugin's Linux transcription bot guide uses when the matching environment variables are unset. They come from the pattern `getenv("NAME") ?: "default"`, with `atoi` converting the retry values and `std::stoull` converting the `uint64_t` meeting number:

```cpp
cfg.meeting_number = std::stoull(getenv("ZOOM_MEETING_NUMBER") ?: "0");
cfg.bot_name = getenv("BOT_NAME") ?: "Transcription Bot";
cfg.join_retry_attempts = atoi(getenv("BOT_JOIN_RETRY_ATTEMPTS") ?: "5");
cfg.join_retry_interval_ms = atoi(getenv("BOT_JOIN_RETRY_INTERVAL_MS") ?: "60000");
```

These lines belong to the C++ function `loadConfig()`, which returns the settings as a `BotConfig` struct.